**Q: I came across something called Hebbia while browsing integrations for Claude. What is it supposed to be?**

Hebbia has a listing in the Claude marketplace on claude.com, where it appears under the tagline "AI for financial rigor". The integration is the Hebbia MCP server. In the listing's own description, it brings Hebbia's institutional intelligence into Claude, and that description is tied to finance work: the listing speaks of drawing on your firm's knowledge for decisions about deals and investments. The marketplace page for Hebbia carries an "Add to Claude" link, which opens in a new tab.